A single question can be asked about each company on a prospect list, with the results used to classify accounts, score how well a prospect fits, or keep facts for personalizing messages. The Enginy plugin's Claude marketplace listing describes this as creating and testing AI Research fields or AI variables, and it assigns the job to the skill named ai-research-builder.